**Q: I just added OAuth to my MCP server on localhost:3000. Can I check that it's wired up before I deal with logins and tokens?**

Yes. Test discovery first, because neither of these requests needs a token:

```bash
curl -i -X POST http://localhost:3000/mcp
curl http://localhost:3000/.well-known/oauth-protected-resource/mcp
```

On a correctly protected Model Context Protocol (MCP) server that uses an HTTP transport, the first command should print a `401` status with a `WWW-Authenticate` header. That `401` is the expected result for a request without a token.

The second command should print the Protected Resource Metadata (PRM) document. Read it and confirm that it contains two values: your MCP server's URL and your issuer, which identifies the authorization server that issues the server's tokens.